**One field for schema-conforming tool calls**

*We define our own tools for the Claude API, and the handlers expect arguments in exactly the shape we declared. Must we beg for that in the description?*

There is a feature for it, called strict tool use, and it makes Claude's tool calls follow your schema. Turn it on by adding `strict: true` to the definition of a custom tool, meaning a tool whose schema you wrote:

```json
{
  "name": "get_weather",
  "description": "Get the current weather for a given location.",
  "strict": true,
  "input_schema": {
    "type": "object",
    "properties": {
      "location": { "type": "string" }
    },
    "required": ["location"]
  }
}
```

Your application still runs each call and returns the outcome in a `tool_result` block, as with any tool that you define.